**`CLAUDE_CODE_ENABLE_TELEMETRY` and `OTEL_LOG_*` in project or local settings**

`CLAUDE_CODE_ENABLE_TELEMETRY` and `OTEL_LOG_*` are examples of OpenTelemetry variables that Claude Code 2.1.282 (September 24, 2026) stopped honoring in project and local settings. The change covered variables that turn on export, set the export endpoint, or capture content. The same release added a startup notice, along with entries in `/status` and `claude doctor`, that listed telemetry variables in a project's settings files that were ignored or that turned telemetry off.